The `matter.md` template in the `matter-workspace` skill of Anthropic's litigation-legal plugin (claude-for-legal repository) opens with a work-product header that differs by role according to the plugin config. Below the title it records slug, opened date, status and confidentiality level. Six sections follow: Parties, Matter type, Key facts, Matter-specific overrides, Related matters and Notes on confidentiality. Matter-specific overrides are defined as deviations from the practice-level playbook that apply to that matter and only that matter.